**Briefing: how the enterprise-search plugin ranks results**

The search-strategy skill, which is marked `user-invocable: false` and describes itself as the core intelligence behind enterprise search in Anthropic's enterprise-search plugin, takes one natural language question, runs parallel searches tailored to each source, and delivers ranked, deduplicated results for synthesis into a single coherent answer. The kind of question shapes both where the search concentrates and how results are scored.

*Where to look.* Decision queries prioritize conversations in chat and email and watch for conclusion signals. Status queries prioritize recent activity, task trackers and status updates. Document queries prioritize Drive, the wiki and shared docs. Factual queries go to the wiki and official docs first and to confirmatory conversations afterward.

*How to score.* Every result is scored on four factors, with weights set by query type:

| Factor | Decision | Status | Document | Factual |
|---|---|---|---|---|
| Keyword match | 0.3 | 0.2 | 0.4 | 0.3 |
| Freshness | 0.3 | 0.4 | 0.2 | 0.1 |
| Authority | 0.2 | 0.1 | 0.3 | 0.4 |
| Completeness | 0.2 | 0.3 | 0.1 | 0.2 |

*What counts as authoritative.* The skill's authority hierarchy also changes with the question. For factual or policy questions, wiki and official docs rank highest, followed by shared documents, email announcements and chat messages. For decision or "what happened" questions, meeting notes lead, then thread conclusions, email confirmations and chat messages. For status questions, the task tracker comes first, ahead of recent chat, status docs and email updates.